**From experiments, specs, support issues, and campaigns to the right Cowork plugin**

Searching literature, analyzing results, and planning experiments are covered by the Biology research plugin in Anthropic's open-source collection for Cowork. Spec writing, roadmap prioritization, and progress tracking belong to Product management. A team triaging issues, drafting responses, and surfacing solutions would use Customer support, and one drafting content, planning campaigns, and managing launches would use Marketing. A Cowork plugin is a package of skills, connectors, slash commands, and sub-agents that tailors Claude to a role.